**Q: Tool hook timeout in Claude Code: it went from 60 seconds to 10 minutes, correct? Which version?**

Correct, and the version was 2.1.3. That Claude Code release changed the tool hook execution timeout from 60 seconds to 10 minutes. Version 2.1.3 also began detecting unreachable permission rules and warning about them. The warnings appear in two places: in the `/doctor` command and after you save rules. They include the source of each rule, so you can see where it came from, along with actionable guidance on how to fix it.